**How many authentication options does a self-hosted worker have on AWS?**

There are two, and both come from AWS. If you use Claude Managed Agents (beta) through Claude Platform on AWS and run tool execution in a self-hosted sandbox, your environment worker can present a key that you generated in the AWS Console, or it can authenticate through AWS IAM (SigV4). A Claude Console environment key is not an option on that platform.